`stream.text_stream` delivers the text of a Claude reply while it is still arriving. In the Anthropic Python SDK, `stream` is the object produced by entering `client.messages.stream(...)` as a context manager. With the async client, the block is opened using `async with`, the text is read using `async for`, and each piece is printed with `end=""` and `flush=True`.

```python
import asyncio
from anthropic import AsyncAnthropic

client = AsyncAnthropic()


async def main() -> None:
    async with client.messages.stream(
        max_tokens=1024,
        messages=[{"role": "user", "content": "Say hello there!"}],
        model="claude-opus-5-6",
    ) as stream:
        async for text in stream.text_stream:
            print(text, end="", flush=True)


asyncio.run(main())
```